# Code review: a GitHub Actions job that skips Dependabot

**Context:** The team plans to list Dependabot for PR Steward, so that PR Steward can attempt a fix when a check fails on a `dependabot[bot]` pull request. The change under review contains this job condition:

```yaml
if: github.actor != 'dependabot[bot]'
```

**Comment 1: the condition doesn't cover PR Steward.** This line skips the job when Dependabot is the actor. PR Steward's pushes, and the labels that it adds and removes, can trigger the workflow too, and the job can run then. The workflow can be running the updated dependency at that point, so please list what this job can reach. The same gap exists for a `github.actor` condition on any other listed bot.

**Comment 2: access depends on who triggered the run.** For most events, a run that Dependabot triggers, or a re-run of that run, receives a `GITHUB_TOKEN` that's read-only by default and Dependabot secrets in place of Actions secrets. A run started by PR Steward's push or one of its labels receives the same `GITHUB_TOKEN` permissions and Actions secrets as a run that a teammate triggers. Go through both before Dependabot is listed.

**Comment 3: editing this file isn't the whole job.** Find out whether our installation of the Claude GitHub App grants write on workflows. With that permission, a PR Steward session can push a workflow file to a new branch, and GitHub Actions can run it there with our Actions secrets. The branch rules on the default branch and release branches don't apply to that new branch.